A real-estate marketer wants a property clip in which the camera moves, gliding across a living room instead of staying fixed. He is choosing between two video models in QuickDesign and wonders which responds better to camera directions. According to the QuickDesign skill for @quickdesign/cli, camera-motion verbs work better in Kling 3 Pro than in Seedance. The examples it gives are "slowly zooms in", "pans left" and "tracking shot". The reason it offers is that Kling 3 Pro produces cleaner cinematic motion when it is explicitly directed. So he should state the movement outright in the prompt, in the slot for action and motion verbs that follows the scene description:

```
A sunlit living room with tall windows. The camera pans left.
<aspect ratio> format.
```

He replaces `<aspect ratio>` with the ratio he needs.